**Q: We set `task_budget` on our Claude Messages API calls, so the platform will cut the loop off when it's used up, yes? I've been treating it as our spending limit.**

No. `task_budget` on the Messages API is advisory, and it is counted in tokens rather than dollars. The model uses it to pace itself within one agentic loop. It is not a platform-enforced cap on spending, so don't rely on it as one.

The hard cap that you have in mind is a different feature: the session budget in Claude Managed Agents. That one is dollar-denominated, enforced by the platform and applied to one session. You set it when creating the session, with the amount given in cents as a string ("500" is $5). Once the session's cost at public list rates reaches the cap, the platform stops issuing new model requests and the session pauses.